LlamaParse can index documents and then search across them with what its Claude marketplace listing calls filesystem-style tools. Four operations are named: locating relevant files, grepping for pattern matches, reading a file in full, and running hybrid retrieval. Indexing and search are among the document understanding capabilities that the listing describes for the LlamaParse plugin, which connects Claude to the service.